**Enable switches and blocked patterns in cross-workspace Grid channels**

A workspace's or channel's enable switch, like a blocked channel pattern, isn't a dependable way to stop Claude Tag for everyone in a channel shared across workspaces in a Slack Enterprise Grid. Three other controls are meant for this: restricting who can use Claude, running `/remove @Claude` in the channel, and turning off the enable switch at the top of the **General** tab on the organization's **Slack** page.